**Approving more spend for an agent that stopped mid-task**

A manager agrees to fund the rest of a job after a Claude Managed Agents (beta) session paused at its spend ceiling. The application's whole task is one session update. Supplying a fresh `max_list_cost` keeps a ceiling in place, while removing the budget lifts it permanently, since that session can't be budgeted again. Either way, acceptance of the update restarts whatever the cap had halted, with no follow-up call. The idle state being cleared here is the one whose `stop_reason` is `budget_reached`.